`compact-2026-09-04` is the Claude API beta for on-demand compaction, meaning a summary of the conversation produced when the client requests one. It matters on models with preserved thinking, such as Claude Fable 5.1 and Claude Haiku 5.5, where each thinking block must match the conversation that produced it. The beta supplies an append-only form (one that changes nothing already sent) for two schemes: keep-tail compaction, which retains recent turns verbatim, and background compaction. Without it, neither scheme has a natural append-only form. Availability depends on model and platform.